An IT contractor, Rosa, is preparing a Windows meeting app for a small clinic's front desk. Before handing it over, she wants to be sure the Zoom library and her program fit together and that the needed file travels with the executable.

The Zoom plugin's troubleshooting checklist for the Zoom Meeting SDK on Windows, in Anthropic's knowledge-work-plugins repository, lists two conditions under linker errors. The project's architecture must match the SDK's architecture, with both set to x64. The SDK's DLL, `sdk.dll`, must also be in the same directory as the executable or somewhere in PATH. The checklist's fix is to copy this file into the project's output directory:

```
SDK\x64\bin\sdk.dll
```

Rosa confirms that her project targets x64 and then copies the DLL so it sits beside the built program.